**How strict is Anthropic's earnings-analysis skill about sourcing? I'm wondering how easily a reviewer could trace a number back.**

Citations are marked mandatory in the quality checklist of the earnings-analysis skill in anthropics/financial-services. Every figure must cite a specific document and date, and every table must carry a document reference. The beat/miss analysis cites where the consensus estimate came from, with its date. Whenever guidance changes are discussed, both the current and the prior guidance must be sourced. Key statistics get footnotes pointing to a specific page or slide, and a quote from the earnings call names the speaker and gives an approximate timestamp.